A veterinary clinic's scheduling agent runs its tools on the clinic's own server and must recall how each pet owner likes appointments booked. Its developer searches for a setting to choose the folder where those notes land.

Claude Managed Agents has no such field. In a self-hosted environment, where tool execution happens on your infrastructure, the SDK worker `EnvironmentWorker` downloads each attached memory store when it claims the session's work item. It authenticates with that item's per-session `secret`. The mount path sits under `/mnt/memory/` and derives from the store's name, so "User Preferences" becomes `/mnt/memory/user-preferences/`. Cloud sessions use the same path, and the session's system prompt describes it to the agent.

Mounting requires the Python, TypeScript or Go SDK worker. The `ant` CLI worker doesn't mount stores, and the feature is unavailable on Claude Platform on AWS or Claude Models on Google Cloud (Anthropic managed).